The first turn of a recipe-planning chat works, but the second won't compile. The C# developer tried to put Claude's reply blocks straight into the history for the next call to `client.Beta.Messages.Create`, hit a type mismatch, and went looking for a `.ToParam()` conversion method.

The Anthropic C# SDK has no such method. On the Claude API's beta endpoint, responses contain `BetaContentBlock` items and requests take `BetaContentBlockParam` items, and the first type is not assignable to the second. The conversion goes through JSON: pass each response block's `Json` to the `BetaContentBlockParam` constructor.

```csharp
using System.Linq;
using Anthropic.Models.Beta.Messages;

messages.Add(new BetaAssistantMessageParam { Content = resp.Content.Select(b => new BetaContentBlockParam(b.Json)).ToList() });
```

Here `resp` is the `BetaMessage` just received, and `messages` is the conversation history.